**Q: Which activity types map to creating and deleting skill versions?**

Two types in the Claude Compliance API activity feed (`GET /v1/compliance/activities`) cover this, each tied to one endpoint:

| Activity type | Logged when |
| --- | --- |
| `platform_skill_version_created` | A skill version is created via `POST /v1/skills/{skill_id}/versions` |
| `platform_skill_version_deleted` | A skill version is deleted via `DELETE /v1/skills/{skill_id}/versions/{version}` |

Both activities carry `skill_id` and `version`. On the first, `version` is the version number of the created version, and on the second it is the number of the deleted version. The field is typed as a string even though it holds a version number. Matching records on `skill_id` and `version` lets you pair a version's creation with its deletion.